**Reading what a token says about its sender**

Sun-hee, a security engineer, is reviewing a request to let Claude in Slack authenticate to her company's Google Cloud pool. Before approving, she wants to know exactly what identifies the caller, so she can write rules against it.

Claude Tag identity tokens all have the same issuer, `https://identity.anthropic.com/agents`. The subject identifies the caller. Every token's subject starts with this prefix and ends with the ID of one agent, which is Claude's identity in one Slack channel:

```text
wimse://identity.anthropic.com/org/<your organization ID>/agent/<agent ID>
```

The organization ID between `/org/` and `/agent/` is also the value of the token's `tenant` claim. Sun-hee can find her organization's own **Issuer** and **Subject prefix** values in **Cloud roles** on the **Federated agent access** page in Claude's admin settings.